"Pick the model on Monday, tune how hard it works on Tuesday, decide about reasoning on Wednesday." That was the schedule a developer drew up for speeding up a homework-help app that runs on the Claude API.

The measured latency search, a staged method for comparing many speed changes on an eval, orders the work differently. Caching is measured first. After that, model, effort level and thinking setting are swept together rather than settled one after another. Each combination of those three is called a configuration: one model at one effort level with one thinking setting. Changing any of the three gives a different configuration.

For the homework app, the developer therefore measures caching, lists the model x effort x thinking combinations, and runs them over the same student questions, interleaved, with the current setup among them. The best configurations carry forward to the stage that tests other changes.